**MCP skills: Team and Enterprise default change on January 21, 2027**

MCP skills, the skills that Model Context Protocol (MCP) servers provide to Claude Code, turn on by default on January 21, 2027 for Team and Enterprise members who sign in with `/login`. Until then, they are off for these members unless the organization turns them on. Organizations with a compliance setting, such as HIPAA, zero data retention, or customer-managed encryption keys, are excepted, and their default stays off.